Outcomes aren't available in self-hosted Claude Managed Agents releases after 0.16.0. A client that sends a `user.define_outcome` event gets a `400` error, and it should put the task in a `user.message` instead. Outcomes that are already open need time as well: let them finish before you upgrade from 0.16.0 or earlier, because any that are still open get no verdict.